Software details, file metadata and data provenance share one home when instrument output is mapped to the Allotrope Simple Model (ASM). In the Field Classification Guide of Anthropic's bio-research plugin (instrument-data-to-allotrope skill), a name like "Chromeleon" maps to `software-name`, "7.3.2" to `software-version`, "experiment_001.xlsx" to `file-name` and a file path to `file-identifier`. The guide illustrates `ASM-converter-name` with "allotropy v0.1.55". Whether the software handled acquisition, analysis or conversion, these fields go in the `data-system-document`.